**Q: Can I just mark every beta feature "unsupported" in our Claude Enterprise CMEK plan?**

That shortcut gives wrong answers. Under customer-managed encryption keys (CMEK) on Claude Enterprise, four beta features split two ways. Claude Science and design systems are encrypted with your key. Claude Security and Claude Code contribution metrics from GitHub are off regardless of your organization's settings.

For betas beyond those four, the general warning applies: beta and research preview features might not be covered by CMEK and can break in CMEK organizations. Anthropic's list of turned-off or changed features is also not exhaustive, so a feature's absence from it doesn't show that the feature is unaffected. Go through the list with your team before you set up CMEK.